**Self-test: which resource or check fits? (MCP tunnels in Claude Enterprise)**

An MCP tunnel lets Claude reach an MCP server through a tunnel hostname, and members use the server through a connector in claude.ai. For each situation, name the next step before reading the answer.

**1. OAuth sign-in succeeded for a tunneled server, and a team lead wants to know whether its tools respond.**
Test the tunnel with a tool call. Connecting the connector checked the OAuth sign-in only, so the tools need this additional test.

**2. A member signed in and approved access, but the connector isn't shown as connected.**
Go to the sign-in troubleshooting entries for Claude Enterprise MCP tunnels and find the symptom there.

**3. A network engineer asks which hostnames and ports the tunnel involves, and how a forward proxy fits in.**
These belong to the network requirements, which cover hostnames, ports, and forward proxy settings.

**4. An engineer running the tunnel with Helm needs to look up a chart value.**
Chart values are part of the tunnel's configuration, together with proxy settings. The word "proxy" appears in two topics: proxy settings are under configuration, while forward proxy settings are under network requirements.

**5. An operator building a maintenance calendar asks whether tunnel credentials last indefinitely.**
Credentials for these tunnels have lifetimes. The limits and credentials topic covers those lifetimes, along with the maximums that apply to the tunnels.